An owner who wants a report on a regular cadence does not have to issue another command to set that up. Having asked for, say, monthly numbers, they receive a single line of confirmation from Claude, along the lines of "Saved. I'll run this the first Monday of each month." This works because scheduling is built into the report-builder skill of Anthropic's Small Business plugin.